**I handle our budget, and engineering wants to turn on Claude Approvals for our GitHub repositories. What would we actually be charged for?**

Claude Approvals bills your organization's usage credits, measured by tokens, for two kinds of work that an Approvals policy starts: Code Reviews and classifier runs. The policy is the rules file in the repository, `.claude/approvals.yml`. A Code Review is a pull request review by Code Review, another Claude Ship agent. A classifier's answer is a model's judgment on a question such as how risky a change is.

Expect these charges during a trial as well: reviews and classifier runs are billed in observe mode, where the check only shows what the policy would decide. Approvals is in public beta for Claude organizations on Team and Enterprise plans.